**Q: Some actions in my iOS Zoom meeting app happen twice, and state gets confusing around reconnects and the waiting room. What does the Zoom plugin's runbook say to verify about events?**

The Meeting SDK iOS 5-Minute Preflight Runbook, in the partner-built Zoom plugin for Claude, gives three points for event and state handling. First, correlate meeting/session state changes with participant identity and role. Second, handle reconnect and waiting-room transitions explicitly. Third, keep callback, promise and event handlers idempotent, so that running a handler again has no additional effect; the runbook's stated reason is to avoid duplicate actions. The second and third points match the symptoms you describe.